User approval comes before any change to Display & Video 360 (DV360) in one Claude marketplace plugin, according to that plugin's listing on claude.com. The listing describes building campaigns and managing budgets, targeting and keyword lists in DV360, then says that every change waits until the user approves it. This claim is made for Display & Video 360 by Markifact.